`agents/documents-reader-mcp.md` defines the reader agent for the Contract Reasoning skill in Anthropic's experimental Claude for Healthcare plugin. It has two jobs. It rescues the documents that the direct sweep (the toolless `claude -p` pass in `sweep.mjs`) couldn't finish, and on surfaces with no `claude` CLI it performs the whole sweep itself. Because it processes untrusted contract text, it is granted exactly five engine tools: `find`, `coverage`, `doc_search`, `doc_text` and `shard_prompt`.